`thinking: {"type": "disabled"}` turns thinking off on Claude Haiku 5.5, and it can be used at `high` effort or below. Without it, adaptive thinking applies, because that mode is on by default and lets the model determine when and how much to think.

```json
"thinking": {"type": "disabled"}
```

Disabling thinking is allowed but isn't the preferred control. Setting the `effort` parameter is the better way to trade response quality against speed and cost on Claude Haiku 5.5.